**Keeping an API key from leaking out of an MCP server**

Keys leak from places where they get written down: code that is committed, URLs and log output. An MCP server that wraps an API for Claude can involve all three, since it has source files, sends requests to the API's address and logs what its tools are doing. If that API requires a key, leave it out of each of them. Store the key in an environment variable and have the server read it from there.